**My DevExpress WinForms form needs text boxes, dropdowns and a lookup field. Do I have to hunt for a separate Dx Winforms skill for each kind of input?**

One skill handles them. The devexpress-winforms-editors skill in Dx Winforms, the DevExpress plugin in the Claude marketplace, is for the DevExpress WinForms Editors suite and covers every editor under `DevExpress.XtraEditors`. That includes the BaseEdit hierarchy of editor classes. Among its members are TextEdit, ButtonEdit, MemoEdit, ComboBoxEdit, ImageComboBoxEdit, CheckedComboBoxEdit and LookUpEdit. Those seven are only part of the coverage, since the skill's stated scope is all the editors under `DevExpress.XtraEditors`.